Searching Slack, Google Docs, internal knowledge bases and the developer documentation was what it took for an Anthropic account executive to answer customers well. Their questions usually concerned the newest details, such as model pricing, SDK behavior, prompt caching discounts and service-level agreements (SLAs) for the batch API. The facts kept shifting because Anthropic ships product changes every 24 to 48 hours. This account comes from the company's profile of Jared Sires, "How one Anthropic seller rebuilt his team's workflows with Claude Code," dated June 5, 2026.